Only one of two hostnames mentions the corporate proxy when a developer at a publishing-rights agency runs `doctor`, the tunnel client's command that shows how it connects to Anthropic. The agency's MCP tunnel in Claude Enterprise is supposed to send its outbound connections through an HTTP forward proxy.

Both `relay.anthropic.com` hostnames need a `path` line naming the forward proxy, so the check has not passed. The fix has four steps:

1. Set the forward proxy's address for the tunnel client. On Helm, it belongs under `tunnel.client.extraEnv`.
2. Remove any `NO_PROXY` entry that matches the hostname.
3. Apply the change to the tunnel stack.
4. Run `doctor` again.

Until the check passes, the direct route to Anthropic must remain open. A tunnel client without the forward proxy's address connects directly and loses its connection when that route closes.